Mei's cleanup script writes one log line for each credential it retires, but three columns come out as unreadable blobs. She had treated every value in the response as flat text.

In the example `APIKey` object returned by the Claude API's Revoke API Key endpoint, which turns a key off permanently, three fields are nested objects:

```json
{
  "created_by": {
    "id": "user_01WxYzAbCdEfGhJkMnPqRsTu",
    "type": "user"
  },
  "principal": {
    "type": "user_actor",
    "user_id": "user_01WxYzAbCdEfGhJkMnPqRsTu"
  },
  "scope": {
    "type": "workspace",
    "workspace_id": "wrkspc_01AbCdEfGhJkLmNpQrStUvWx"
  }
}
```

This excerpt shows that each object names its identifier differently. `created_by` pairs `id` with the type `"user"`, `principal` pairs `user_id` with the type `"user_actor"`, and `scope` pairs `workspace_id` with the type `"workspace"`. Mei changes her script to read `created_by.id`, `principal.user_id` and `scope.workspace_id`.